**Q: Where does the quarter label in an S&P Global earnings preview come from, and what happens if it's unclear?**

A: It comes from the name of the earnings call. Under the Fiscal Quarter Rule of the `earnings-preview-single` skill (S&P Global plugin, Anthropic's `anthropics/financial-services` repository), Claude takes the fiscal quarter and fiscal year exactly as stated in the call name returned by `get_next_earnings_from_identifiers` or `get_earnings_from_identifiers`. "Walmart Q4 FY2026 Earnings Call", for instance, means the quarter is Q4 FY2026. That label is used verbatim in the report title, headers, tables and all references. When the call name is ambiguous, the skill says to cross-reference it with the period labels from `get_financial_line_item_from_identifiers`.